`tab_id` values come from your application. In the browser use tool (`browser_toolset_20260801`) on the Claude API, Claude addresses each tab by this identifier, and you may choose any stable string for it, such as the page identifier from your automation library or a counter of your own. One restriction covers reuse: don't give a `tab_id` to another tab while a tab with that identifier is still listed as open in an earlier result.